A small studio builds a lesson-planning assistant on self-hosted Claude Managed Agents, installed with Docker Compose. One developer adds the model gateway's address and credential to `.env`, but the server picks up other values. Her terminal still exports a Claude API key and base URL from another project.

Shell values override the ones in `.env`. When the server keeps the default `anthropic` provider and calls a model gateway (a proxy that the team runs), the variables `ANTHROPIC_BASE_URL`, `ANTHROPIC_API_KEY` and `ANTHROPIC_AUTH_TOKEN` belong in `.env`, not in the shell. To stop stray shell values from winning, she puts `env -u ANTHROPIC_BASE_URL -u ANTHROPIC_API_KEY -u ANTHROPIC_AUTH_TOKEN` in front of each `docker compose` command:

```bash
env -u ANTHROPIC_BASE_URL -u ANTHROPIC_API_KEY -u ANTHROPIC_AUTH_TOKEN docker compose up -d
```

The command here is `docker compose up -d` because a restart doesn't reread `.env`.